An app that looks up managed Cisco and Polycom rooms in Zoom works with four APIs: Get a Managed Room, List Managed Rooms, Get a Room Template and List Room Templates. The classic OAuth scopes reference in the Zoom plugin for Claude (anthropics/knowledge-work-plugins) groups those four under `crc_rooms:read:admin`. The six APIs that create, update or delete a managed room or a room template appear under a separate Conference Room Connector scope, `crc_rooms:write:admin`.